# How to change your organization's seat allocation in Claude for government

Seat allocations appear on the **Billing** page of the Claude for government organization admin portal. This page is meant for organization owners, and besides seats it shows the balance the organization spends from and any spend caps set on it.

## 1. Open the Billing tab

Look for **Billing** in the navigation. The tab appears only when the billing account, the funding pool that pays for your organization, is active and your own organization is active on it. If the tab is missing, one of those conditions is not met.

## 2. Read the Seats section

**Seats** shows the seats allocated to your organization. The right to change them belongs to whoever manages the billing account.

## 3. Follow the path that matches who manages the account

**The tenant administrators manage it.** Ask a tenant administrator to make the change.

**Your organization manages it.** A Primary Owner sees the account's seat pool in the **Seats** section and can make the change there:

1. Find the seat tier that needs a different allocation.
2. Enter the number you want for each tier.
3. Click **Save**.

## 4. Check the result

The new allocation takes effect immediately, so confirm the numbers before clicking **Save**. A save can also be refused, which makes it worth checking the outcome before telling anyone that the seats are available.